**Having review findings applied instead of only listed**

Sofia, a graduate student maintaining lab software, ran reviews in Claude Code and then made every suggested change herself. She wanted the fixes written into her files.

Claude Code 2.1.152 (May 27, 2026) made this command apply review findings to the working tree after the review, surfacing reuse, simplification and efficiency suggestions:

```
/code-review --fix
```

In that release, `/simplify` invoked `/code-review --fix`. The two separated the next day: 2.1.154 (May 28, 2026) changed `/simplify` to run a cleanup-only review (reuse, simplification, efficiency, altitude) and apply the fixes, instead of running the full bug-hunting review. Going by 2.1.154, Sofia uses `/code-review --fix` when she wants bugs hunted and fixed, and `/simplify` when she wants tidying alone.